Kofi has been asked to write test questions for a warehouse-inventory tool server that a teammate built. One tool's description is terse, and the repository holding its implementation is a click away.

The MCP Server Evaluation Guide, part of the mcp-builder skill in Anthropic's anthropics/skills repository, says he should leave it closed: at no stage of creating an evaluation should the code of the MCP server implementation itself be read. The instruction appears in step 3, Developing Understanding, and again in step 4, Read-Only Content Inspection. The guide measures a server's quality by how well its schemas, descriptions and functionality let an LLM with no other context answer realistic, difficult questions. Kofi works instead from the target API's documentation, the tools' input/output schemas, docstrings and descriptions, and later from read-only tool calls.